**Q: Some of our machines aren't ready for Cowork yet. Does that block the whole Claude Desktop rollout for Claude for Government?**

It doesn't have to. An agency deploying Claude Desktop for Claude for Government can roll out Chat first and enable Cowork later.

Chat, Cowork, and Code are all part of the Claude Desktop app, which your IT team deploys. Staging matters for agencies leaving Claude for Government Web, because the web app is retired and users need Claude Desktop to work with Claude. With a Chat-first rollout, people can start using Chat in the app while you prepare the remaining devices, and Cowork is enabled afterward.